**Design note: a release assistant that users can talk to while a build runs**

*Goal.* Our Python assistant uses async tools on the Claude Messages API, which need no beta header of their own. It answers a slow call at once with a `tool_result` whose `status` is `"running"` and sends the outcome later. Users must be able to type during a build. We start from the sample Python loop based on the docs tutorial "Build an async tool loop", which sends a single user message at the start.

*Decision 1: keep typed text in its own store.* The sample's `add_results` function, which puts tool results into `messages`, assumes that the last message contains only results, and it rebuilds that message. We therefore won't append user text there. The text is stored apart from the results, and `add_results` assembles every `user` message with the tool results first and the text after them.

*Decision 2: a new message interrupts both waits.* The loop waits in two places. One is a hold, where it leaves Claude's call to the `wait` tool unanswered. The other comes after Claude ends its turn while a call is still running. An incoming user message has to end the wait in either place.

*Decision 3: store responses whole.* A response can include thinking blocks, so `messages` gets the entire `content` of each response. The sample already does this, and we won't filter it.

*Known gap.* The sample prints `text` blocks and nothing else. Any text that arrives as a `thinking` block never reaches the screen, which matters in a chat interface, so display code is a separate work item.